Two drafts of a screening prompt exist for a dog-walking app's reviews, and the team is split over which to ship. Nobody has a number for either one, and the developer is about to invent a scoring method from scratch.

That is unnecessary, because moderating content is a classification problem: each review is assigned a label, such as violation or no violation. The Claude Cookbook's classification recipe (https://platform.claude.com/cookbook/capabilities-classification-guide) outlines techniques that also determine the accuracy of a Claude moderation system. The team needs example reviews that should be flagged and examples that should not, including edge cases such as a metaphorical "killed it", and can apply those techniques to both drafts. After launch, the assessment should continue regularly, with metrics such as precision and recall guiding further prompt refinements.